Claude Opus 5.6, along with Claude Fable 5.2, Claude Sonnet 5.6 and Claude Haiku 5.5, belongs to Anthropic's current lineup, and these models excel at coding and at reasoning. The lineup's descriptions reflect both strengths: Claude Opus 5.6 is meant for long-running agentic coding and knowledge work, while Claude Fable 5.2 is meant for demanding reasoning and long-horizon agentic work. All four are available through the Claude API.